**Q: How has Adobe been using Claude Code's auto mode?**

According to Anthropic's August 7, 2026 article on auto mode, the Adobe group using it is the merchandising platform team. That team is responsible for keeping pricing and promotional pages on Adobe.com accurate and current across 90+ countries and 30+ languages. It built an agentic loop to build and verify those pages, and it ran the loop in auto mode so that engineers receive finished pull requests (PRs) for review.

Auto mode is the Claude Code permission mode that sends each tool call through a classifier instead of prompting a person to approve it. The classifier targets actions that are irreversible, destructive, or aimed outside the user's environment.